"No vendor to outlive — ten years from now, `grep` still works on your corpus." This line sums up an argument for local ownership of meeting records kept as markdown files. A second point in the same argument concerns acquisitions and subpoenas: if either happens to a cloud memory tool, locally kept recordings are not that vendor's to surrender. Both claims are made in the Claude marketplace listing for the plugin Minutes Conversation Memory.